**Q: I'm new to plugins and a bit nervous about this. Do I need to memorize special commands to get the Shippo plugin for Claude to do anything?**

You don't. The Shippo plugin for Claude is used through plain-language requests, and its Claude marketplace listing tells users to "Just ask in plain language." The listing offers four examples of what to ask for: rate-shop a parcel (compare shipping prices for it across carriers), buy the right label, check a delivery status, or confirm an address before you ship. You describe the shipping task in ordinary words, as you would in any other conversation with Claude.